List Workspaces in the Claude API can be called from a shell with curl against `api.anthropic.com`. The request is a GET with no body, and it carries the API key as a bearer token in the `Authorization` header. The `anthropic-version` header, set here to `2026-10-21`, is optional for this endpoint.

```bash
curl https://api.anthropic.com/v1/organizations/workspaces \
    -H 'anthropic-version: 2026-10-21' \
    -H "Authorization: Bearer $ANTHROPIC_API_KEY"
```